A vineyard-mapping startup already reaches Claude through Google Cloud. Its developer wants an agent to process survey files on a throwaway Linux machine, and has begun scripting virtual machines by hand on the assumption that hosted machines come only with the direct Claude API.

Cloud sandboxes in Claude Managed Agents are offered more widely than that. Apart from the Claude API, they are available in beta through Claude Models on Google Cloud (Anthropic managed) and through Claude Platform on AWS. The Google Cloud offering that counts is the Anthropic-managed one, so the developer should confirm that the startup uses it.

Instead of the hand-made machines, the developer creates a `type: cloud` environment once and passes its ID when starting each session. Every session receives a fresh, isolated container. The feature requires the beta header `managed-agents-2026-04-01`.